**One fix that clears several retry rejections**

Taking the partial response back out of a retry resolves more than one rejection after a Claude refusal. It works when the request has `output_config.format`, when `tool_choice` is `any` or `tool`, and when a mismatch error was caused by appended assistant content that differs or isn't accepted. The token stays on the resent request. If server tools ran before a refusal on a request with an output format or forced tool, this resend is rejected too. The feature returning these errors is fallback credit, in beta under `fallback-credit-2026-07-01`.